**Prompt generator tool: release date and location**

The prompt generator tool was released on May 10, 2024 and was made available through the Developer Console, according to the evaluation set of the Claude Cookbook guide "Retrieval augmented generation" (July 2, 2024). The same evaluation set counted the Developer Console with its prompt generator among the interactive ways to learn Claude's capabilities, alongside the Claude Cookbooks and their Jupyter notebooks.